**Reviewing a PR that treats "fewer results than `limit`" as the last page when listing Claude Enterprise group members. Is that safe?**

It isn't, so ask for a change. The Admin API endpoint `GET /v1/organizations/rbac_groups/{rbac_group_id}/members` returns only people who are currently members of one of your enterprise's organizations. Because of that filter, a page may come back shorter than the `limit` you requested even though more results remain. For example, a request with `limit=20` could return 17 entries with `has_more` set to `true`, and the code in that PR would stop there and miss the rest of the group. The loop should decide on the response's `has_more` field and finish only when it is `false`, regardless of how many entries a page held.